**Plan: start a chat with no thinking at low effort, then raise effort when the user asks something hard. Any catch on the Claude Messages API?**

There are two, depending on the model. Several Claude models let you turn off thinking only when effort is `high` or lower. Claude Opus 5 and Claude Haiku 5.5 (`thinking.type` of `"disabled"`) and Claude Sonnet 5.5 (`"between_tools"`) carry that ceiling.

The second catch breaks your plan directly: on the models with this limit, effort can't change partway through a conversation. Choose a level at or below `high` when the conversation begins and keep it. Effort still applies to the text and tool calls while thinking is off.